Some hill-climbing runs on a Claude-powered app keep all eval cases in one set rather than dividing them into train cases and test cases. Such a run has no test-score delta to put in its headline. It reports instead how much the score over the entire set changed from baseline to winner, and it marks that whole-set figure as directional so that readers know which kind of result it is.